A deprecation announcement from Anthropic on September 4, 2024 told Claude API developers that a set of models was being phased out. Those models were then retired on November 6, 2024, the same day as the Instant models. The models named in that September announcement were the Claude 1 models. A different announcement, on January 21, 2025, covered Claude 2, Claude 2.1, and Claude Sonnet 3.